Verify, restart, then watch the rollout: that sequence is shared by the setup-created and self-supplied certificate authority (CA) replacements for a Claude Enterprise MCP tunnel on Helm.

```bash
kubectl -n mcp-tunnel get secret mcp-tunnel -o jsonpath='{.data.tls\.crt}' | base64 -d |
  openssl verify -no-CApath -no-CAstore -CAfile ca.crt &&
  kubectl -n mcp-tunnel rollout restart deployment/mcp-tunnel &&
  kubectl -n mcp-tunnel rollout status deployment/mcp-tunnel
```

Any result other than `OK` means no revocation. If you supplied the CA, run this beside the new `ca.crt` you made. If setup created it, fetch the file beforehand from the `mcp-tunnel` Secret, replacing any local `ca.crt`, through the path `{.data.ca\.crt}`:

```bash
kubectl -n mcp-tunnel get secret mcp-tunnel -o jsonpath='{.data.ca\.crt}' | base64 -d > ca.crt
```